`client.getMediaStream()` in the Zoom Video SDK returns the stream used to start video and audio, but it works only after `client.join()`. The `build-zoom-video-sdk-app` skill in the partner-built Zoom plugin, in Anthropic's knowledge-work-plugins repository, flags calling it earlier as a common mistake and a silent failure, since the call returns undefined. The correct order is:

```javascript
const client = ZoomVideo.createClient();
await client.init('en-US', 'Global');
await client.join(topic, signature, userName, password);
const stream = client.getMediaStream();  // Works!
```